**Q: Does Claude Cowork have its own permission system? I set my tools to "Needs approval," so I assume Claude always checks with me first.**

Permissions work the same way as in chat. You control which MCPs (connections that give Claude tools) you connect, how often they ask for permission, and Claude's internet access.

Your assumption holds in Manual mode but not in Auto. In Auto mode ("Automatically approve"), a tool set to "Needs approval" can run without asking you, unless an automated check flags the action as risky, and that check can miss things. Skip mode approves such tools outright. Use Manual to approve each "Needs approval" action yourself. Before extending access beyond Claude's default settings, carefully assess how much you trust the MCP or website involved.